Consider a change that finishes a Claude application's whole task sooner but delays the moment the user first sees output. One number improved while another slipped. If the user watches both and has set no allowance, the slipping metric is held to its current value and may not get worse. That assumption is the default in the `/claude-api latency-optimize` workflow for the worst acceptable value of what it calls a second wait.